A contractor has added TestDino's server address to his coding agent, and the client reports a connection, yet no testing tools show up in his conversation. He suspects a mistake in his configuration.

The troubleshooting advice in the TestDino Plugins README points to a different cause. When the TestDino MCP server (the service that links an agent to TestDino data) connects but no tools appear, the fix is to start a new chat, because some clients attach MCP tools only at chat creation.

Two other problems have their own fixes. If authorization fails, he should sign in with the correct TestDino account. If project access is missing, he should reconnect with a token that has the correct scope. For his symptom, a new chat is the step to take.